**Briefing: design rules for a Zoom webhook handler**

*Subject:* recommendations from the "Meeting Details with Event Subscription" guide in the partner-built Zoom plugin for Claude. A webhook handler is the endpoint that receives Zoom's event messages, such as `meeting.started` or `meeting.ended`.

**Expect duplicates.** According to the guide, webhooks may be delivered multiple times. Its recommendation is idempotent handling, in which a second delivery of an event produces no further change. A repeated join event, for example, should not add a second attendance record.

**Track by UUID.** A meeting UUID is the identifier the guide prefers for tracking. The reason given is that it is more reliable than the meeting ID for recurring meetings.

**Answer with 200.** The handler should return HTTP 200 even when its own processing hits an error. The stated purpose is to prevent retries.

**Keep the events.** All events should be stored for audit, and the guide names debugging and compliance as the uses of that log.

**Know what a bad signature means.** The guide lists two causes for an invalid webhook signature: a wrong secret or a modified payload. The remedy is to verify that WEBHOOK_SECRET matches the app configuration. In the guide's sample handler the signature is checked before events are processed, using a `verifyWebhook` helper that compares the `x-zm-signature` header with an expected value:

```javascript
// Verify signature
if (!verifyWebhook(req)) {
  return res.status(401).send('Invalid signature');
}
```

In that sample, a request with an invalid signature therefore gets a 401, and the 200 response is sent after event handling.